**Q: What scopes go with the files inside a Zoom Team Chat legal hold matter? Is listing them different from downloading them?**

Listing and downloading have separate scopes. The granular OAuth scopes reference in the Zoom plugin (`partner-built/zoom-plugin` in Anthropic's knowledge-work-plugins repository) gives `team_chat:read:list_legal_hold_matter_files:admin` for "List legal hold files by given matter" and `team_chat:read:legal_hold_matter_file:admin` for "Download legal hold files for given matter". Both use the `read` action and both end in `:admin`, with no other variant listed. The names are close, so compare them carefully: the list scope has a `list_` prefix and the plural `files`, and the download scope has the singular `file`.

```
team_chat:read:list_legal_hold_matter_files:admin
team_chat:read:legal_hold_matter_file:admin
```